Accepting cross-origin requests from the agency's Claude for Government host and being reachable from the networks users work on are two requirements to check before putting Claude into Excel, Word, and PowerPoint. The host matters because it is the origin of the Office add-in, and the network path matters because the pane on each device makes the connection itself. Both requirements apply to every connector used by Claude for Microsoft 365, an early access add-in in Claude for Government.